**I'm working on a Zoom Contact Center integration for iPhone and iPad. Does the Zoom plugin for Claude have any troubleshooting help for iOS, and what does it cover?**

Yes. The Zoom plugin for Claude, a partner-built plugin in the GitHub repository anthropics/knowledge-work-plugins, has a page titled "iOS Common Issues" inside its contact-center skill. The file is `partner-built/zoom-plugin/skills/contact-center/ios/troubleshooting/common-issues.md`.

Five problems are listed there, and each comes with a cause and a fix:

1. The service starts, but its view never appears.
2. Moving the app between background and foreground breaks the session.
3. A rejoin URL arrives, but the rejoin fails.
4. Channel sessions are duplicated or stale.
5. The error callback signature has drifted.